Comparing the decisions of the claude-cookbooks content moderation pipeline with the expected labels of its samples takes two commands and an API key. First comes the dependency install:

```bash
pip install anthropic python-dotenv
```

Then, with `capabilities/content_moderation/` as the working directory and an `ANTHROPIC_API_KEY` available, the evaluation starts with the `run_eval.py` script in the `evaluation` folder:

```bash
python evaluation/run_eval.py
```